**I assumed the helplines Claude shows cover any emergency. If someone is injured or in physical danger, is that where to start?**

No. The crisis support resources shown in Claude, which are crisis helplines and a digital safety plan, are not meant for medical emergencies, active injuries, or situations where you are in immediate physical danger. In those cases, contact emergency services or go to your nearest emergency room. The number is 911 in the US and Canada, and 112 in much of Europe. Helplines do a different job: their responders specialize in emotional and mental health support, such as listening, working through overwhelming feelings, and helping you make a plan for staying safe.